After years in a corporate legal department, a lawyer has opened her own office. She used to write memos to the board and set reserves, and she wants to know what takes their place in a solo setup.

The cold-start-interview skill in the litigation-legal plugin (GitHub repository anthropics/claude-for-legal) defines the translations Claude uses when it writes a solo practice profile:

- The solo equivalent of a "board memo" is a "client update letter."
- The solo equivalent of "reserve methodology" depends on side: a "case-value read" for plaintiff work and an "exposure read" for defense work.

If she represents plaintiffs, her profile speaks of a case-value read; if she defends, it speaks of an exposure read. The mapping lets in-house template sections be rewritten in solo terms, since the skill bars accounting-standard language from a solo profile.